**The `image` content block in the Claude API**

An `image` block places a picture inside a user message sent to the Claude API. The message's `content` is a list of blocks, and the image is one entry in that list. Its `source` object has three fields: `type` set to `"base64"`, `media_type` naming the format, and `data` holding the base64-encoded image as a string. The Claude Cookbook image tutorial (March 3, 2024) uses this Python form for a JPEG, where `base64_string` is the encoded file:

```python
{
    "type": "image",
    "source": {"type": "base64", "media_type": "image/jpeg", "data": base64_string},
}
```